Reporters at a regional newspaper chat with a drafting assistant by day, and an unattended loop works through council minutes overnight. Both run Claude Sonnet 5.5 on the same Claude API key, so an engineer plans to pool their logs and compute one figure for lost reasoning.

Pooling would blur the result. Preserved thinking invalidates `thinking` blocks when the conversation before them is edited, and the edits depend on the harness, the code that assembles each request. In a preserved-thinking migration, distinct traffic classes count as separate harnesses even when they share a key, and an interactive chat path and a background agent loop are two classes.

The engineer should note both classes when setting the scope, then run each stage once per class: a break profile (the record of which conversations break and where), a set of fixes, and every validation. A fix confirmed on reporter chats still needs validating on the overnight loop.